**I'm rolling out `managed-mcp.json` while developers have Claude Code open. I figure they still need to restart for it to take full effect. True?**

True. Since Claude Code 2.1.326, a `managed-mcp.json` file added mid-session may apply at the next check, but open sessions must be restarted for it to apply in full. The changelog's word is "may", so do not count on the file taking hold in a running session, and ask developers to restart.

They may notice the rollout before that. Version 2.1.326 also added a message explaining why MCP servers stop loading when an administrator adds `managed-mcp.json` during a session.